**Q: I see an "effort" option for Claude. What does it actually change?**

It controls how thoroughly Claude works through a task on its own before it returns an answer to you. The setting is available in Claude Chat and Cowork on claude.ai.

Effort doesn't force a fixed amount of work onto every request. Claude still sizes its work to the problem you give it, and the effort setting shifts that baseline up or down. It acts as a behavioral signal: a lower level directs Claude toward doing less, such as briefer thinking and fewer checks, and a higher level gives it more room to try things and verify the result.